# Decision guide: when Cursor's Nate Schmidt reaches for Claude Fable 5

Nate Schmidt evaluates frontier models at Cursor, an AI coding agent. In a July 2026 Anthropic customer story, he described how he and his team choose between Claude Fable 5 and cheaper, less intelligent models. The guidance below reflects his practice and his judgments.

**Is the route already clear?** Schmidt's rule is: "If you have a good sense of what the path from A to B looks like, you might not need Fable. If you're at A and you have no idea where B is, Fable is an excellent choice."

**Is the work routine?** His team gives routine work to faster, lighter models and brings in Claude Fable 5 where capability is the constraint. Schmidt says this pairing, meant to balance cost and performance, is the most effective setup the team has run.

**Is the problem among the very hardest?** For what he calls "the p99 of problems," Schmidt optimizes for time to solution, and he thinks Fable is the best model for solving Cursor's hardest problems.

**Has the project been shelved for lack of time?** His team took up rewrites that everyone agreed would be better but nobody could justify spending weeks on, because Claude Fable 5 can carry enough of the skeleton. In his words, "It lowers the activation energy to work on these types of tasks."

**Would supervision eat the time saved?** Schmidt found that with Claude Fable 5 he no longer had to repeat his goals, remind the model of context, spell out the solution or audit the results.